**Who validates structured tool results in a Rust MCP client**

The Model Context Protocol (MCP) specification asks clients to check `structuredContent` against a tool's `outputSchema`, and in Rust that check falls to application code. The tutorial client `mcp-client-rust` compiles each declared schema at connection time and later tests each successful result with it:

```rust
let validator = Validator::new(&schema).with_context(|| {
    format!("Failed to compile output schema of tool {}", tool.name)
})?;
self.output_schemas.insert(tool.name.to_string(), validator);
```

`Validator` comes from the `jsonschema` crate. The extra dependency is needed because the `rmcp` SDK (3.4 in this client) performs no such validation.